**Q: My program has to consume what the agent returns. With the Claude Agent SDK, is describing the shape I want in the prompt my only choice?**

No, there is a dedicated option for it. Set `outputFormat` in TypeScript or `output_format` in Python to give the agent a structured output schema. The feature is called structured outputs, and this option is where its schemas are configured.

It sits in the same options object as the model, the tool list and the turn cap, meaning `Options` in the TypeScript SDK and `ClaudeAgentOptions` in the Python SDK. Don't confuse it with `systemPrompt` / `system_prompt`, which sets the agent's instructions. The schema for structured output belongs in `outputFormat` / `output_format`.